No text, a summary of reasoning, progress updates between tool calls, or short titles: these are the four things that `thinking_delta` events can carry in a streamed Claude Messages API response. The choice is made by the thinking display setting, with the values `"omitted"`, `"summarized"`, `"updates"` and `"titles"`, the last two in beta. Left at its default on Claude Mythos Preview or a Claude 4.7 or later model, it is `"omitted"`.